**Which HTTP method changes a vault or credential in Managed Agents?**

Changing a vault (an Anthropic-managed credential store) or one of the secrets inside it is done with `POST` in the Claude Managed Agents beta API. For the vault itself, the request goes to `/v1/vaults/{vault_id}`, and the operation is called UpdateVault. For a single secret, the path needs both IDs, `/v1/vaults/{vault_id}/credentials/{credential_id}`, and the operation is called UpdateCredential. Creation uses `POST` too, but on the collection paths `/v1/vaults` and `/v1/vaults/{vault_id}/credentials`.